A payroll software team has confirmed that its onboarding-assistant sessions have all finished. The next job in the Kubernetes upgrade is clearing the pods where agents work, in both of the team's environments.

In self-hosted Claude Managed Agents, the dispatcher manages sandboxes, and it's stopped before the sandbox pods are ended. The servers keep running during this step:

```bash
kubectl -n cma scale deployment cma-dispatcher --replicas=0
kubectl -n cma wait --for=delete pod -l anthropic.com/role=dispatcher \
  --field-selector=status.phase=Running --timeout=2m
kubectl -n cma delete pod -l anthropic.com/role=sandbox
```

The team runs the three commands once per environment and changes only the namespace after `-n`. A deployment with `earlierNames` set to `true` uses the earlier object names in commands.